If grading an identical output twice can produce different verdicts, a score difference between two Claude prompts or configurations may reflect the grading and not the systems compared. Numbers from such an eval are likely to actively mislead the person relying on them. For that reason an auditor places the problem among the first items reported to the eval's owner, above concerns that leave conclusions intact. Its name in eval audits is a non-deterministic judge, one of the high-severity flaws.